**Q: I administer a Claude Console organization that's linked under our company's parent organization. I was planning to set up single sign-on just for my org. Is that the right level?**

It's one level too low. A parent organization, which normally comes with Claude Enterprise, holds linked Claude Console and Claude Enterprise organizations, and single sign-on is set up on that parent for all of them. Your organization is covered by the parent's setup.

Some other features follow the same pattern. The Compliance API, which reads records for audits, is an example: it is turned on once for the parent and then applies to every linked organization, including yours. Only some features work this way, so check each one. Workspaces, for instance, sit inside the Claude Console organization itself.